**Calling the Claude API from an EKS pod's token file in Python**

A pod with a projected token on disk, say at `/var/run/secrets/anthropic.com/token` and exposed as `ANTHROPIC_IDENTITY_TOKEN_FILE`, needs no hand-written exchange or refresh logic for Workload Identity Federation. The Anthropic Python SDK performs both once it has the path. Wrap the path in `IdentityTokenFile` and pass it as `identity_token_provider` to `WorkloadIdentityCredentials`.

```python
import os

import anthropic
from anthropic import IdentityTokenFile, WorkloadIdentityCredentials

credentials = WorkloadIdentityCredentials(
    identity_token_provider=IdentityTokenFile(
        os.environ["ANTHROPIC_IDENTITY_TOKEN_FILE"]
    ),
    federation_rule_id=os.environ["ANTHROPIC_FEDERATION_RULE_ID"],
    organization_id=os.environ["ANTHROPIC_ORGANIZATION_ID"],
    service_account_id=os.environ["ANTHROPIC_SERVICE_ACCOUNT_ID"],
    workspace_id=os.environ.get("ANTHROPIC_WORKSPACE_ID"),
)
client = anthropic.Anthropic(credentials=credentials)
```